**`NODE_EXTRA_CA_CERTS` for the Claude Code VS Code extension**

`NODE_EXTRA_CA_CERTS` points Claude Code at the root CA certificate of a proxy that inspects TLS traffic. With VS Code extension version 2.1.307 or later, ask your IT team for that certificate as a PEM file. Set the variable to the file's full path, without `~`, in the `env` block of `~/.claude/settings.json`:

```json
{
  "env": {
    "NODE_EXTRA_CA_CERTS": "/etc/ssl/certs/example-ca.pem"
  }
}
```

On Windows, double each backslash, as in `C:\\certs\\example-ca.pem`. For a window connected to WSL, an SSH host, or a dev container, both the certificate file and the setting belong on that system.